**Q: Claude API batch results come back as one big JSON array, correct? I'm about to write the parser.**

No, they arrive as a `.jsonl` file, and the endpoint streams it. JSONL stands for JSON Lines, a format with one JSON value on each line, so write your parser to read line by line. The Claude API endpoint is named Retrieve Message Batch results:

```
GET /v1/messages/batches/{message_batch_id}/results
```

A Message Batch is a batch of Message creation requests, and `{message_batch_id}` identifies the batch whose results you want. The path ends in `/results`. Without that ending, the GET retrieves the Message Batch itself.